A school district's technology coordinator is reorganizing the district's Claude plugin library over the summer and wants teachers to stop adding new items to it for a few weeks. Several submissions are already waiting for approval, and he worries that pausing will throw them away.

Setting **Publishing** to **Off** fits. This setting, under **Policy** in **Organization settings** on Claude Team and Enterprise plans, controls whether members can publish skills and plugins to the organization. With **Off**, members can't publish, and **Publish to org** doesn't appear for them.

The requests that were already waiting are hidden until publishing is turned back on, so he shouldn't expect to see them in the meantime. To make the change he needs to be an Owner or Primary Owner, or on Enterprise hold a custom role that includes managing the organization's libraries.